At Aiko's office, outbound traffic has to pass through a corporate proxy, while internal hosts must be reached directly. She wants to test a hosted MCP server from her terminal and also an internal one.

The MCP Inspector CLI honors the conventional proxy environment variables for connections to remote HTTP/SSE servers. `HTTPS_PROXY` and `HTTP_PROXY`, or their lowercase forms, choose the proxy. `NO_PROXY` lists hosts that skip it.

```bash
export HTTPS_PROXY=http://proxy.example.com:8080
export NO_PROXY=internal.example.com
mcp-inspector --cli https://api.example.com/mcp --transport http --method tools/list
```

The request to `api.example.com` goes through the proxy, and a request to `internal.example.com` is exempt. She needs no Inspector-specific flag for either case. The variables concern remote HTTP and SSE servers, and the Inspector web client's backend follows them too.